An integration test suite for an insurance-quote bot creates an assistant and a few conversations on every run. Its author is writing a teardown helper, `remove(thing)`, and assumes that one kind of request will clear both.

The two resources differ in Claude Managed Agents (beta). A session can be either deleted or archived. An agent, the saved configuration that sessions reference, has no delete operation and can only be archived:

```
DELETE /v1/sessions/{session_id}           # DeleteSession
POST   /v1/sessions/{session_id}/archive   # ArchiveSession
POST   /v1/agents/{agent_id}/archive       # ArchiveAgent
```

The helper needs two branches. Test sessions can go through `client.beta.sessions.delete` (Python or TypeScript). Test agents go through `client.beta.agents.archive`, which is permanent: the agent turns read-only, new sessions cannot reference it, and no unarchive exists. A suite that shares one agent across runs must not archive it during teardown.